**How to list RBAC Groups with the Anthropic Terraform provider**

This procedure reads RBAC Groups through the `anthropic_beta_rbac_groups` data source of the Anthropic Terraform provider, which is in public beta.

First, point the configuration at the provider's only official source address, `anthropics/anthropic`, and run `terraform init`, which installs it from the Terraform Registry.

```hcl
terraform {
  required_providers {
    anthropic = {
      source = "anthropics/anthropic"
    }
  }
}
```

Second, declare the data source. An empty block fetches all groups, because the optional `max_items` argument is then unset:

```hcl
data "anthropic_beta_rbac_groups" "all" {}
```

To cap the result, give `max_items` a number. The block below fetches at most ten items. Writing `max_items = 0` does not return an empty result; zero behaves like an unset value, and all items are fetched.

```hcl
data "anthropic_beta_rbac_groups" "some" {
  max_items = 10
}
```

Third, read the groups from the read-only `items` list. The attribute `source_type` on each entry is a String that tells how the group came to exist. It is `"direct"` for a group created directly, for example in the organization's admin settings, and `"scim"` for a group provisioned by the identity provider. No other values are available.

Finally, check `role_ids` before relying on it. A `null` there does not mean the group has no roles. It means role data was temporarily unavailable, and a retry is needed to tell that case apart from an empty list.